# How Prompt Caching Matches a Request in the Claude API

Prompt caching in the Claude API reuses the beginning of a prompt that an earlier request already sent. It works as a prefix match, and every design rule for caching follows from that property: a change at any point in the prefix invalidates the cache for all content that comes after the change.

A breakpoint is a `cache_control` marker attached to a content block. The API builds the cache key from the exact bytes of the rendered prompt, from its start up to each breakpoint. Because the comparison is made on bytes, two prompts that mean the same thing can still miss. If they differ by one byte at position N, every breakpoint at a position >= N loses its cache entry.

The differences that cause a miss are often small. A timestamp that advances between requests is enough, and so is a JSON object whose keys come out in another order. Swapping one tool in the tools list for another has the same effect, since the tool definitions are part of the rendered bytes.

Position is measured in the rendered prompt, which the API assembles in a fixed sequence: `tools` -> `system` -> `messages`. Two consequences follow. First, a breakpoint on the last system block covers the tools as well as the system prompt, because both lie in front of it. Second, a changed tool definition sits ahead of the system prompt and the messages, so it invalidates breakpoints in both of those parts of the request.